**I can't find where to set the model or prompt on my Managed Agents environment. What am I missing?**

You're looking at the wrong object. In Claude Managed Agents (beta), the model, the prompt, and the tools are set on the agent. The environment answers a different question, which is where the agent's tools and code run: in a cloud environment that Anthropic manages, or in a self-hosted sandbox on your infrastructure.

Because of that separation, one agent definition serves both options. Nothing about the model, prompt, or tools is tied to the environment type. To move from cloud to self-hosted, you keep the agent, create a `self_hosted` environment, and reference its ID in new sessions and deployments.